`ant auth status` names some credential other than Google Cloud on a library consortium's cataloging server, even though the Google project and workspace are set. The server earlier called the Claude API using federated identity tokens.

The team wants Claude Models on Google Cloud (Anthropic managed), the Anthropic-operated Claude API reached with Google credentials. In the `ant` CLI (latest release, 1.43.0 or later), several older settings each outrank the Google Cloud ones: an API key, an auth token, a profile, and Anthropic's Workload Identity Federation variables. All of them have to be cleared:

```bash
unset ANTHROPIC_API_KEY ANTHROPIC_AUTH_TOKEN ANTHROPIC_PROFILE
unset ANTHROPIC_FEDERATION_RULE_ID ANTHROPIC_ORGANIZATION_ID \
  ANTHROPIC_SERVICE_ACCOUNT_ID ANTHROPIC_IDENTITY_TOKEN \
  ANTHROPIC_IDENTITY_TOKEN_FILE
```

Three flags take priority in the same way, so scripts must drop `--profile`, `--api-key-stdin` and `--auth-token-stdin`. Afterward, `ant auth status` should show `Google Cloud` as active.